Wei is updating his company's system diagram ahead of a move from Claude Enterprise. He draws an arrow from the desktop app to the cloud and gets stuck on the label: who handles the conversation at the other end?

With Claude Desktop on 3P (Claude Desktop routing inference through a third-party provider), the provider determines who processes the data:

- On Amazon Bedrock and Google Cloud, the cloud provider processes conversation data in the region or routing option the organization chooses. The app doesn't send user data, prompts, or completions to Anthropic.
- On Microsoft Foundry, Anthropic operates the Claude models as an independent processor for Microsoft.

Some models add their own data retention and data sharing requirements, so the provider alone doesn't finish the diagram. Wei draws one version per candidate provider and adds a note to check the requirements of each model the company plans to enable.